# Worked Example: Sorting Requirements for a Marketing Hire

Suppose a business owner wants a post for a marketing manager and offers three hypothetical requirements: expertise in enterprise accounts, knowledge of the owner's particular industry, and a marketing degree. The Job Post Structure Guide, a reference file in the job-post-builder skill of Anthropic's Small Business plugin, has rules that apply to this list.

First comes context. The guide's About the Role paragraph describes success 12 months in, meaning what the hire will have built, shipped or changed, and it exists to ground the responsibilities that come after it. Here the owner says the hire should own the company's presence in enterprise accounts by then.

Next, each line faces the guide's test for the Required list: "Would we reject a strong candidate who didn't have this?" Required stays tight because each entry filters people out.

- **Enterprise accounts.** The owner would reject someone without this background, so it remains Required. The wording changes from "expertise in enterprise accounts" to "experience with enterprise accounts", because the guide prefers "experience with" where possible as less intimidating and still accurate.
- **Industry knowledge.** The owner would not turn away a strong applicant who lacked it. It moves to Preferred (nice to have), which holds qualities that make a candidate exceptional but are not dealbreakers.
- **Marketing degree.** The owner agrees that experience could validly stand in for it. The guide's inclusive language checklist says to avoid unnecessary degree requirements in that situation, so the degree comes off the Required list.

What We're Looking For now has one Required line, enterprise account experience, with industry knowledge under Preferred.